Claude artifacts created in a chat before September 16, 2026 continue to work. Any links that were published for those artifacts still open as well. The Claude Help Center explains how to share one of these earlier artifacts or how to unpublish it.